**A generated file that never shows up in suggestions**

Oksana is debugging a front-end build and wants Claude to examine a file in her output folder, which git ignores. The file never appears among the @-mention suggestions. When she selects lines in it, the chat panel adds at most the file's path.

The cause is `claudeCode.respectGitIgnore` in the Claude Code VS Code extension, which is `true` by default. It excludes files that match `.gitignore` patterns from @-mention suggestions for workspace-relative paths and from selection context in the chat panel. The selection filter also depends on VS Code's `search.useIgnoreFiles` being on, which is the default.

Oksana searches VS Code's settings for `claudeCode.respectGitIgnore` and turns it off. Selected text is still withheld for workspace files matching `files.exclude` or `search.exclude`. The selection filter covers the chat panel only: the Claude Code CLI in VS Code's integrated terminal can receive text selected in these files.